The `stats` object in the example response of Get Session Thread, a beta Claude API endpoint for Managed Agents, reports the timing of one execution thread. It has three numeric fields, each named in seconds: `active_seconds`, `duration_seconds` and `startup_seconds`. All three are 0 in the example:

```json
"stats": {
  "active_seconds": 0,
  "duration_seconds": 0,
  "startup_seconds": 0
}
```